**Finding out which service sent a message**

Two back-office services send requests to the same agent thread under different AWS IAM roles. Chen, the administrator, has been asking developers to prefix each message with the service name so he can tell them apart. The agent runs on Claude Managed Agents (beta) on Amazon Bedrock.

The Stream Session Thread Events endpoint's example `user.message` event already identifies its sender:

```json
{
  "id": "sevt_011CZkZGPp1iBcp4kaQSihUm",
  "content": [
    {
      "text": "Summarize claim 2291.",
      "type": "text"
    }
  ],
  "sent_by": {
    "arn": "arn:aws:iam::111122223333:role/ExampleRole",
    "role_id": "AROAEXAMPLEID",
    "type": "role_actor"
  },
  "type": "user.message",
  "processed_at": "2026-03-15T10:00:00Z"
}
```

Here `id` has the prefix `sevt_`, `content` is an array of blocks such as a `text` block, and `processed_at` is a timestamp. The `sent_by` object names an IAM role through `arn`, `role_id` and `type: "role_actor"`. Chen can read `sent_by.arn` to see which role sent a message.